Engineers at a game studio report that their link to the in-house repository server has vanished. Amara, the IT lead, needs to learn which connection was removed. She remembers it only by the label the team last used.

The Compliance API activity feed has the answer. When an admin deletes a GitHub Enterprise (GHE) configuration, `GET /v1/compliance/activities` records a `ghe_configuration_deleted` activity, returned as a `GheConfigurationDeleted` object. Amara passes `activity_types[]=ghe_configuration_deleted` to see only those entries.

Its `display_name` field holds the name the configuration had at the time it was deleted, which she can match against the label she remembers. The entry can also carry `hostname` and `port`. These three fields are optional and may be null. The `ghe_configuration_id` string and the `actor` tell her which configuration was removed and who removed it.